A startup error in a TypeScript Agent SDK result can end with this line in `errors`:

```text
Set sandbox.failIfUnavailable=false to allow unsandboxed execution.
```

It comes from a Claude Code session that requires the sandbox, for instance with `failIfUnavailable` on, when the sandbox can't start. From Agent SDK v0.3.314 onward, the result's `startup_failure_reason` field calls this `sandbox_required_unavailable`. Asking for bypass permissions mode while running as root also makes Claude Code refuse to start, and the same field (Agent SDK v0.3.274 or later) reports it as `bypass_root`.